Checking a grading model by hand later requires having each answer and the decision about it side by side. So when you compare Claude models in an eval, send your prompt through the full set of test inputs once per model under test and write all of the answers to a file. Nothing can be graded until those answers exist. Then, as the LLM judge (the second model that grades answers) rules on each one, store its decision beside the answer. That stored decision is the judge's verdict.